# Reference sheet: triggers and responses in Claude Code 2.1.247 and 2.1.248

Some changes in these Claude Code releases are rules that fire on a specific condition. The table lists each trigger with the response and the version that introduced it.

| Trigger | Response | Version |
|---|---|---|
| `/ultrareview <PR#>` is run | A check before launch that the GitHub account connected to the Claude account can access the repository, with an explanation of the fix | 2.1.248 |
| The GitHub CLI token lacks the `workflow` scope | `/web-setup` shows a warning | 2.1.248 |
| A plugin marketplace name contains control or invisible characters | The name is rejected | 2.1.247 |
| `/plugin` or `claude plugin` prints marketplace-supplied text | The text is escape-safe | 2.1.247 |
| A markdown link target points at a network or automounter path, contains a control character, or leads with an invisible character | The terminal hyperlink renders as plain text | 2.1.247 |
| A Sonnet 5 session on the 1M window reaches about 967K tokens | The session auto-compacts | 2.1.247 |

Three rows need background. The `/ultrareview` check replaced a later failure, which used to occur after the cloud session had started. The `/web-setup` warning exists because pushes to very large repositories can be rejected when the token has no `workflow` scope. The Sonnet 5 threshold was about 934K tokens before 2.1.247 set that model's default auto-compact window to its full 1M context.